A workshop attendee has patched tau2-bench to pass thinking and effort settings through environment variables, run task 0, and is now staring at a cost figure without knowing whether it is what he should expect.

Two reference points appear in the tau2-bench file of the eval-audit-and-sweep skill, from Anthropic's "Picking the Right Model" workshop. On task 0, haiku-4-5 with no knobs set runs at about $0.018. On the same task, opus-4-7 with adaptive thinking and high effort runs at about $0.12. The file's rule for reading his number is: "Anything in between with thinking/effort set means the env vars didn't reach the call." The variables in question are `TAU2_AGENT_THINKING` and `TAU2_AGENT_EFFORT`, and the cost can be read from the terminal's `Agent Performance Metrics` panel.